**Recipe: have Claude name a houseplant shop, using the Anthropic PHP SDK**

*You need:* PHP, Composer, and a Claude Console account. Authenticate either by signing in with `ant auth login` or by exporting an API key as `ANTHROPIC_API_KEY`.

*Step 1: fetch two packages.* A single Composer command pulls in both the SDK, `anthropic-ai/sdk`, and `guzzlehttp/guzzle` with the version constraint `^7`.

```bash
mkdir claude-quickstart && cd claude-quickstart
composer require "anthropic-ai/sdk" "guzzlehttp/guzzle:^7"
```

*Step 2: write the header of `quickstart.php`.* Load the autoloader, then import three classes. `Client` comes directly from `Anthropic`, while `Model` and `TextBlock` come from `Anthropic\Messages`.

```php
<?php
require 'vendor/autoload.php';

use Anthropic\Client;
use Anthropic\Messages\Model;
use Anthropic\Messages\TextBlock;
```

*Step 3: send the request.* Write `messages` after `$client->` with no parentheses, since it is a property of the client. The values go in as named arguments, and the token limit is spelled `maxTokens`.

```php
$client = new Client();

$message = $client->messages->create(
    model: Model::CLAUDE_OPUS_5_6,
    maxTokens: 1000,
    messages: [
        ['role' => 'user', 'content' => 'Suggest five names for a houseplant shop.'],
    ],
);
```

*Step 4: print the text.* The response holds its output in `content`, a list of blocks. Echo the ones that are instances of `TextBlock`, each followed by a line ending.

```php
foreach ($message->content as $block) {
    if ($block instanceof TextBlock) {
        echo $block->text . PHP_EOL;
    }
}
```

*Step 5: run it.* From the project directory, type `php quickstart.php`. The suggestions from Claude Opus 5.6 appear in the terminal.